One failed request shortly after a token refresh is expected when the Anthropic TypeScript or C# SDK runs on its own with a Linked billing credentials file, the sandbox file holding a customer's OAuth access token. Repeat the call once, and it goes out with the new token. Other clients can reload the file and resend at that point. The trigger in Linked billing, part of the Claude Platform OAuth beta, is that the previous token starts returning `401` within a few minutes of the refresh.